**A backlog of old blog comments needs screening before we republish it. Nobody is waiting on the result. What's the economical approach with Claude?**

Moderate the comments in batches. Batch content moderation means placing several user messages inside one prompt to the Claude API and asking Claude which of them warrant moderation, rather than sending each comment in its own request. The purpose of the technique is to reduce cost, and it is meant for situations where real-time moderation isn't necessary. An archive cleanup fits that condition. Larger batches can lower costs further but might slightly reduce quality, so expect to experiment with how many comments go into each prompt.